Fully managed, open-source PostgreSQL on Aiven can run in the customer's own cloud account, an arrangement called BYOC, or in AWS, Google Cloud, Azure, DigitalOcean, OVHcloud, UpCloud or Oracle Cloud. Within the Aiven plugin listed in the Claude marketplace on claude.com, the skill whose description covers this PostgreSQL service and these hosting choices is `aiven-postgresql`.